**Calling the Claude Code Usage Report with curl**

The Claude Code Usage Report, a beta organization endpoint of the Claude API, can be requested from the command line like this:

```bash
curl -G https://api.anthropic.com/v1/organizations/usage_report/claude_code \
    -H 'anthropic-version: 2026-10-21' \
    -H "Authorization: Bearer $ANTHROPIC_API_KEY" \
    -d 'starting_at=2026-07-01'
```

The command sends a GET request, authenticates with the key in `ANTHROPIC_API_KEY` as a bearer token, and asks for the metrics of July 1, 2026 (UTC). It includes the `anthropic-version` header with the value `2026-10-21`, although that header is optional for this endpoint.